# Troubleshooting: no Owner or Admin can sign in to Claude

**Applies to:** Claude Team plans, Enterprise plans and Claude Console organizations that use single sign-on (SSO), meaning login through the company's Identity Provider (IdP).

## Symptom

None of the organization's Owners or Admins can sign in, so nobody can open the settings where the SSO configuration would be fixed.

## Possible causes

Three examples of events that can lock out every administrator:

- **An expired credential.** SAML connections use the IdP's X.509 signing certificate, and OpenID Connect connections use a client secret. If **Require SSO** is on and the credential has already expired, no one can sign in to update it, because every sign-in option routes through SSO.
- **An Identity Provider change.**
- **A group mapping that removed the administrators.** Group mappings are a provisioning feature based on IdP group membership.

The list is not exhaustive, and the recovery path is the same whenever all Owners and Admins are shut out.

## Resolution

1. Contact Anthropic Support.
2. Send the request from the email address of an Owner or the Primary Owner.
3. Support verifies your ownership of the organization.
4. Support helps you regain access.
5. Once back in, correct the configuration yourself, for example by updating the expired credential through "Manage SSO" in the **Authentication** section and clicking "Test sign-in."

## Prevention

To avoid the expiry case, note the expiry date of the certificate or client secret in your IdP and rotate it ahead of time.